**Q: Where did Group by > Project go? I used it in the Claude tab's sidebar to see all of a project's tasks in one place, and I can't find it anymore.**

It was removed. In third-party (3P) deployments of Claude Desktop, the Group by > Project option left the Claude tab's sidebar as of version 19.9903.0 (2026-12-10). The removal was reported a few days later, in the release notes for v19.28495.1 (2026-12-15), so the option can be missing on a computer that hasn't reached that later version. To see a project's tasks together in the sidebar, pin the project. Pinning is the way to get that view in the Claude tab on version 19.9903.0 and later.